The `/messages` suffix on a local session's path returns that session's transcript in the Claude Compliance API. A local session is one that ran on a user's machine, and the endpoint is limited to Claude Enterprise organizations. Send a Compliance Access Key with the `read:compliance_user_data` scope in `x-api-key`:

```bash
curl --fail-with-body -sS \
  "https://api.anthropic.com/v1/compliance/apps/sessions/local/clls_01HxKpLmNoPqRsTuVwXyZaBc/messages" \
  -H "x-api-key: $ANTHROPIC_COMPLIANCE_ACCESS_KEY" \
  -H "anthropic-version: 2026-10-21"
```

Messages arrive unmasked in the paginated `data` array, with a `session` envelope and `next_page` beside it.